New to the email agent demo in the anthropics/claude-agent-sdk-demos repository, Lena drops a React file into `agent/custom_scripts/components/` because the folder name seems right. That folder is meant for component metadata, not React code.

The demo's UI State and Components System spreads across three places. React components, along with `ComponentRegistry.ts` where they are registered, belong in `client/components/custom/`. The backend managers `ui-state-manager.ts` and `component-manager.ts` live in `ccsdk/`. The remaining folders sit under `agent/custom_scripts/`:

- `ui-states/` holds state templates.
- `actions/` and `listeners/` hold scripts that update UI state, such as the listener `task-extractor-listener.ts`.
- `components/` is for component metadata.
- `.logs/ui-states/` collects state update logs.

Lena moves her file to `client/components/custom/` and adds it to the registry there.